**"It looks faster" versus "it is this much faster"**

Some Claude API latency tests can support only the first of those statements. Seeing the noise takes running the current setup twice on the eval, the project's quality test, and a named budget may not stretch to that across every task. The fallback is repeating the runs on fewer tasks and reporting which way the wait moved rather than by how much. That fallback is measuring on a slice of the eval.